**Summarizing a long guide in a browser your app runs**

A task that asks Claude to summarize a long product guide needs the guide's paragraphs, not a tree of tagged buttons and links. The browser use tool has a member for that: it gives back the page's visible wording as plain text, with the main article content placed first in priority. That member of `browser_toolset_20260801` is `get_page_text`. The reference-tagged accessibility tree comes from `read_page` instead, and documentation, articles and similar pages are better matched to the plain-text read.